A woman who runs a small online pottery shop spends most of her working day in Claude, drafting product copy and planning launches. Her contacts and mailing lists live in Loops, and she is tired of switching to another tab every time she needs to touch them.

The Claude marketplace has a listing that addresses this. The Loops plugin appears at claude.com/marketplace/plugins/loops under the tagline "Run Loops with Claude." According to that listing, users can work with Loops without leaving Claude, and the method is conversational: "Just tell Claude what you want to do."

To get started, she opens the listing and uses its "Add to Claude" link, which opens in a new tab. After that, by the listing's account, she can describe a Loops task in her own words inside Claude.